Webhooks in Claude Managed Agents are notifications delivered to an HTTPS endpoint of yours. They are sent when events happen in your Managed Agents resources. A change in a session's status is one example of such an event, so a webhook can tell your service that a session has moved from one status to another.